Upgrading the Claude Python SDK to 1.0.0 or later, or moving to a TypeScript or Ruby release that sends API version `2026-10-21`, removes a feature that older agent code may depend on. The removed piece is the old client-side compaction option of the tool runner, the beta helper that runs the tool loop. Server-side compaction (beta `compact-2026-01-12`) is a supported way to compact with the runner.